**Q: I've got a server in `managedMcpServers` with transport `policy-only`, and I also use the plugin allowlist. Doesn't the managed entry already count as permission?**

It does not. In Claude Desktop on 3P (third-party deployments), the plugin allowlist is `allowedPluginMcpServers`, available since version 2.2553.0, which holds URL patterns for the remote MCP servers that user-installed and marketplace plugins can connect. When that key is set, a `managedMcpServers` entry whose `transport` is `policy-only` does not allow its server. You need to list the server's URL in `allowedPluginMcpServers` as well:

```json
{
  "allowedPluginMcpServers": [
    {"serverUrl": "https://mcp.example.com/*"}
  ]
}
```

Replace the example pattern with one that matches the address of your `policy-only` server.